**Sending a user message to a session in PHP, with tracing**

*I have a session object from the Anthropic PHP SDK. How do I send it a user message, and can that request show up in my OpenTelemetry trace?*

Use `$client->beta->sessions->events->send()`, found under the client's `beta` namespace. Pass the session ID first, then an `events` array containing a `user.message` event whose content is a list of blocks. Making the call while your own span is active connects it to your trace:

```php
$scope = $span->activate();

try {
    $client->beta->sessions->events->send(
        $session->id,
        events: [
            [
                'type' => 'user.message',
                'content' => [['type' => 'text', 'text' => 'Summarize the open issues']],
            ],
        ],
    );
} finally {
    $scope->detach();
    $span->end();
}
```

In this code `$client` is an `Anthropic\Client`, `$session` is your session, and `$span` is a span you started. Your span contains the SDK span, which contains the API span.